**Getting one day of activity for every member**

An administrator who wants to see what each person in an organization did on a particular day needs per-user metrics. The Claude API supplies them as a list of rows, one per member, ordered by email address and delivered through cursor-based pagination. Claude Enterprise organizations can request this list with an API key that carries the `read:analytics` scope. The request is a GET to the List User Activity endpoint:

```http
GET /v1/organizations/analytics/users
```